Claude Sonnet 5.5 and Claude Haiku 5.5 are trained to resist prompt injection that arrives through tool results. As a consequence, they can regard a system message positioned right after a tool result as untrusted text and ignore it. Words the user adds mid-task should go in a `text` block after the last `tool_result`, inside the same `user` message:

```
user message:
  tool_result block (first)
  tool_result block (last)
  text block: the user's words
```